Hovering over a property in the editor, the developer of a crossword clue generator sees an unfamiliar generic type, `ApiEnum<string, Effort>`. He wants Claude to work harder on weekend puzzles, and he starts writing a small helper method to wrap his chosen level in that type.

The helper can be deleted. In the Claude C# SDK, `ApiEnum<string, Effort>` has an implicit conversion from the `Effort` enum, which means C# performs the conversion on assignment with no cast or constructor. An enum value goes straight into `OutputConfig.Effort`:

```csharp
OutputConfig = new OutputConfig { Effort = Effort.High },
```

The same direct assignment works for `Effort.Low`, `Effort.Medium` and `Effort.Max`. The effort parameter lives under `OutputConfig` on the request and is not a top-level property of `MessageCreateParams`.